A platform engineer at an insurance company notices that risky actions get blocked in Claude Desktop on third-party inference (3P) even for a model where he never confirmed that Amazon Bedrock reviews anything. He wants to know what is doing the blocking and whether he can count on it next year.

The answer may be the built-in safety check in Claude Code, the component that runs Claude Desktop's sessions. In Auto mode, where a safety check blocks actions it judges risky, the built-in check steps in to review actions when the model provider doesn't. It has an end date: February 16, 2027, at 10 AM Pacific Time (18:00 UTC). The date is the same for all organizations, so the engineer should plan his deployment around it and confirm before then that the provider reviews actions.